# How to send Claude Code traffic to Claude Platform on AWS through an LLM gateway

An LLM gateway is a proxy that an organization runs between Claude Code and the model provider. Use this setup only when your gateway team has named Claude Platform on AWS as the provider. It replaces `ANTHROPIC_BASE_URL` with provider-specific variables.

**1. Set four variables.** Substitute your own gateway URL and workspace ID. In Bash or Zsh:

```bash
export ANTHROPIC_AWS_BASE_URL=https://llm-gateway.example.com/anthropic-aws
export ANTHROPIC_AWS_WORKSPACE_ID=wrkspc_01ABCDEFGHIJKLMN
export CLAUDE_CODE_SKIP_ANTHROPIC_AWS_AUTH=1
export CLAUDE_CODE_USE_ANTHROPIC_AWS=1
```

The skip-auth variable stops Claude Code from signing requests with the cloud provider's credentials, because the gateway holds those.

**2. Launch from the same shell.** Start `claude` in the shell where you exported the variables, then run `/status`.

**3. Read the Status tab.** Every cloud provider route prints the same kind of rows under its own provider's name. Amazon Bedrock serves as the pattern:

```text
API provider: Amazon Bedrock
Bedrock base URL: https://llm-gateway.example.com/bedrock
AWS auth skipped
```

For Google Cloud's Agent Platform, the matching rows are `Vertex base URL` and `GCP auth skipped`. Microsoft Foundry is the exception: its auth skipped row appears only when `CLAUDE_CODE_SKIP_FOUNDRY_AUTH` is set. A `Proxy` row with the proxy URL also appears if your traffic passes through a corporate proxy.

**4. Check the base URL row.** When that row is absent, the variable never reached the Claude Code session.